Secure practices around agent-to-agent communication and the Model Context Protocol (MCP) in highly regulated sectors, along with multi-agent approaches, were among the subjects on which Anthropic and one of its banking customers were sharing best practices for AI development. Anthropic's customer story names that customer as N26, a fully licensed digital bank that began working with Claude in 2024.